An engineering lead is preparing to ship a paid product built on several community-maintained libraries. She asks the legal team whether running a license check will settle the question of selling it.

The check in question is the `/ip-legal:oss-review` skill of the IP Counsel Plugin in Anthropic's claude-for-legal repository. It examines the open source (OSS) licenses in a repository against the organization's OSS policy and flags license obligations and incompatibilities. It does not approve a commercial-use decision. In the words of the plugin's README, "engineering and legal decide that together."

In practice, counsel runs the skill to get the list of flagged obligations and conflicts, and then she and the lawyers sit down with that output to make the call on commercial use themselves. The skill's result informs the decision without standing in for it.